**Q: We tag our claude.ai Projects with cost codes. Can I pull token usage for one code through the Claude API?**

Yes, with the `tags` query parameter of the beta `GET /v1/organizations/analytics/usage` endpoint. It has two forms. `tags[claude_project][cost_code][]=CC4410` matches the tags of the claude.ai Project the usage ran in. `tags[claude_apps][cost_code][]=CC4410` matches the value that `tags.claude_apps[cost_code]` shows in `group_by[]`.

```
GET /v1/organizations/analytics/usage?starting_at=2026-03-01T00:00:00Z&tags[claude_project][cost_code][]=CC4410
```

A request with this filter gets a 400 when it uses a parent organization's API key, or when the organization can't use these tags. The filter's keys and values are part of the URL, so they can appear in request logs. The endpoint needs a `read:analytics` key or an Admin API key and is unavailable to organizations with HIPAA readiness enabled.